**Q: What's the smallest useful Claude Code slash command I can write?**

A Markdown file with one frontmatter field and one line of prompt is enough. The command-development skill in Anthropic's plugin-dev toolkit (in the anthropics/claude-plugins-official repository) gives this as its simple review command:

```markdown
---
description: Review code for issues
---

Review this code for quality and potential bugs.
```

The block between the `---` lines is YAML frontmatter, and here it holds only `description`, the brief text used for `/help`. Everything below it is the prompt. This pattern takes no arguments, references no files, runs no bash and sets no `allowed-tools`.